**Q: Our app shows short, two-sentence definitions of terms. My boss insists Opus will be clearly better for this. What would we really see if we tried all three Claude models?**

With the same definition prompt sent through the Claude API to each model, Claude Opus 5 takes the longest and reads the most polished. Your boss is right about the polish, but on a two-sentence definition it's wasted. Claude Sonnet 5 tightens the writing up a little. Claude Haiku 4.5 comes back with a very competent two-sentence answer, often in under a second.

For this feature, Haiku 4.5 (`claude-haiku-4-5`) is plenty, and it's also the lowest-cost tier. Run the comparison on your own terms to confirm that its answers are ones you would ship.